**A teammate saved a filter in Jira and I'd like to reuse its query in a script. If I fetch the filter over the API, I get the JQL back too, don't I?**

You do. In the Jira Cloud REST API, `GET /rest/api/3/filter/{id}` returns one saved filter, including its `jql`, the query it runs. To find the filter first, search with `GET /rest/api/3/filter/search`, which takes `filterName`, `accountId`, `projectId` and `orderBy`.

The jira-api skill in Anthropic's claude-tag-plugins repository also covers creating a filter: send `POST /rest/api/3/filter` with `name`, `jql`, `description` and `favourite`, keeping the British spelling of that last field. Dashboards are listed with `GET /rest/api/3/dashboard`, whose `filter` parameter takes `my` or `favourite`.